The Models API on Claude Platform includes a per-model value, `capabilities.code_execution.supported`, that answers one question ahead of time: does this model support programmatic tool calling? That feature lets Claude call your tools from code in a code execution container. Reading the value before sending a request is more reliable than going by accepted tool versions, since Claude Haiku 4.5 accepts `code_execution_20260120` without supporting the feature.